Turning a GitHub integration on or off for an organization is visible in Anthropic's Compliance API through `GET /v1/compliance/activities`. Enabling an integration is logged as `claude_github_integration_created`. Disabling one is logged as `claude_github_integration_deleted`, even though the type name says "deleted". A change to an integration's configuration gets a third type, `claude_github_integration_updated`.